**Q: How do I reach my self-hosted Claude Managed Agents server on Kubernetes from a laptop? Forward the port and hit `localhost:8400`?**

Forward the port, but connect to `127.0.0.1`, not `localhost`. On a new install, where the Service is named `cma-server`, run this in its own terminal:

```bash
kubectl -n cma-server port-forward --address 127.0.0.1 svc/cma-server 8400:8400
```

The `--address 127.0.0.1` flag makes the command fail when another program already holds the port. Treat that failure as a reason to stop: the program listening there could read the keys that you send to it. Free the port, rerun the command, and only then continue. A server values file with `earlierNames: true` uses different names, and its Service is `cma-onprem`.